**Parameters of the Claude API's Archive Workspace endpoint**

Archive Workspace, the Claude API endpoint at `POST /v1/organizations/workspaces/{workspace_id}/archive`, has a single path parameter. That parameter is `workspace_id`, a string that identifies which Workspace gets archived. The endpoint also accepts a header named `anthropic-version`, whose value is a string and which is optional. A request that includes the header can send it as `anthropic-version: 2026-10-21`.